The built-in browser in Claude Cowork works in the Claude Desktop app on macOS, Windows, and Linux (beta). Cowork on web or mobile can use it too, provided the desktop app is online. Its rollout is gradual, so a Team or Enterprise organization may not see the Built-in browser setting in Organization settings until the rollout reaches that organization.